Staring at an empty prompt box in the Claude desktop app's **Code** tab, a junior developer named Omar wonders whether Claude Code expects special commands, and whether he should test it on his company's largest repository.

No special syntax is needed. A session is a conversation with Claude about his code, and he starts one by typing a task in ordinary language, for example:

- `Find a TODO comment and fix it`
- `Add tests for the main function`
- `Create a CLAUDE.md with instructions for this codebase`

As for the project, a small one that he knows well is the fastest way to see what Claude Code can do. The Code tab requires a Pro, Max, Ultra, Team, or Enterprise subscription.